An analyst's script was still downloading files from the internet, even though the endpoint administrator had set a key in config.toml whose name sounded like the right one. He had used `network_isolated` under `[sandbox]`. In the Claude Science desktop app, that key doesn't control network access from the sandbox, the local environment on the member's computer where the app executes code.

The key that blocks network access from the code-execution sandbox is `enabled`, in a different bracketed group:

```toml
[sandbox.network]
enabled = false
```

The line belongs in each member's config.toml, which can be deployed through an MDM or endpoint tool.

These keys belong to the standalone desktop app. It has closed, and Claude Science is now in Claude; access to the app ended on December 16, 2026, or January 8, 2027 for Enterprise.